**How many runs stood behind each tau2-bench retail score**

The tau2-bench retail benchmark has 114 conversational agent tasks. For its two searches with the Claude API skill's `hillclimb` command on September 6, 2026, Anthropic divided them into 57 search tasks and 57 held-out tasks, and the search never read the held-out half. Evidence varied by role. Starting points and the confirmed configuration were each the mean of three held-out runs. Steps that the search kept were judged on two runs only, and the remaining candidates got one or two. The agents were earlier models, Claude Opus 5 and Claude Sonnet 5.